PopHIVE is the Claude marketplace plugin for harmonized US public health surveillance data from the Yale School of Public Health. On the nature of that data, its listing states: "All data is public, aggregate, and de-identified." The word "all" applies the statement to every topic the plugin covers, from respiratory disease activity and chronic disease prevalence to injury trends and childhood vaccination coverage.